**"Your sign-in won't be saved on this device"**

"Your sign-in won't be saved on this device" is the notice that Claude Desktop on Linux (beta) shows when it can't reach an unlocked keyring. The app saves your sign-in in the desktop's keyring, such as GNOME Keyring or KDE Wallet, so without one you sign in again at every launch. If a keyring is installed but locked, unlock it. After any keyring fix, restart the app and sign in, then quit and launch once more to confirm that it opens with you still signed in.